An agent on Claude Managed Agents that learns a team's project conventions during one session will not have them in the next, because sessions start fresh by default and the built-up state is lost at session end. The same applies to a user's preferences, the agent's prior mistakes and domain context. To carry that kind of information across sessions, a developer uses the beta feature called memory stores.